For a catering-quote agent built on Claude Managed Agents with multiagent orchestration on, the developer wants two saved searches. One should show a single line of work in order, such as the menu costing. The other should show everything done for a customer's job.

OpenTelemetry spans from a session carry an ID for each view:

- `gen_ai.conversation.id` holds the session thread ID. Grouping by it selects one thread, and sorting those spans by start time lets him read the thread as a transcript.
- `anthropic.session.id` selects the whole session with all its threads, across traces.

The first attribute powers the menu-costing view, and the second powers the whole-job view. Tracing for Managed Agents is available on every model on the Claude API, Claude Platform on AWS, and Claude Models on Google Cloud (Anthropic managed).